**Why a redirected or slow configuration endpoint fails in Claude Desktop**

If an organization's configuration endpoint replies with a `3xx` status, Claude Desktop reports an error and does not go on to the new location. An endpoint that needs longer than 30 seconds fails as well, since that is the timeout. Refusing redirects is deliberate: it stops a same-origin open redirect from exfiltrating the bearer token. Both behaviors belong to the bootstrap request, the `GET` the app sends to `bootstrapUrl`, so that URL has to be answered directly by the bootstrap server that returns the user's settings.